**I'm new to handling data access requests and have no idea where to look for someone's data. How does the claude-for-legal privacy plugin go about it?**

Step 3 of the dsar-response skill, in the privacy-legal plugin of Anthropic's claude-for-legal repository, has Claude walk your organization's systems list from the practice CLAUDE.md. For each system it records whether it was queried, whether data was found and what was found. The skill's table covers the production database, analytics (e.g., Mixpanel, Amplitude), support tickets (e.g., Zendesk), CRM (e.g., Salesforce, HubSpot), email marketing (e.g., Marketo), logs, backups and third-party processors. Two rows carry notes: backups are usually exempt from deletion, and third-party processors may need to be notified for deletion.